**Q: I'm reviewing the JWT handling in anthropics/claude-tag-wif-gateway-sample. With several accepted issuers, I assume a token is only ever checked against the keys of the issuer it names. Correct?**

Correct. The Claude Tag gateway sample keeps signing keys per issuer and picks the set by the token's `iss` (issuer) claim. That claim must exactly equal one of the accepted issuers. A token that names any other issuer is rejected before key lookup, and a token is never checked against another issuer's keys.

The signing algorithm gets the same early treatment. ES256 is the only one accepted, and both `alg=none` and algorithm-confusion attempts are rejected before the gateway looks up a key.